**`content` in a Claude API `tool_result` block**

The `content` field of a `tool_result` block, the block that returns a client tool's output to Claude, accepts either a plain string or a list of content blocks. Four block types are allowed in the list: `text`, `image`, `document` and `search_result`. Because the field is optional, an empty result can consist of just `type` and `tool_use_id`:

```json
{
  "role": "user",
  "content": [
    {
      "type": "tool_result",
      "tool_use_id": "toolu_01A09q90qw90lq917835lq9"
    }
  ]
}
```